An escalation brief should name a concrete request and a date. The request might be "investigate root cause" or "prioritize fix", or it might ask for a product decision or approval of an exception. The date marks when the issue needs resolution or an update. In the template used by the customer-escalation skill of Anthropic's customer-support plugin, both items go under the heading What's Needed.